An Anthropic zero data retention (ZDR) agreement applies to exactly three kinds of product. The first is eligible Anthropic APIs. The second is Anthropic products that use the customer's Commercial organization API key, which includes Claude Code accessed via the API. The third is Claude Code for Enterprise plans. No other product falls under the agreement. Within these products, Anthropic does not store inputs or outputs except where needed to comply with law or combat misuse or harm.